The inverse route is a check within step 4 of the Claude Security plugin's configuration interaction audit. It looks for option-gated paths that reach the same protected handlers or resources without traversing the enforcement point, the code location where the security check executes, at all. Bypasses of this kind never appear in the enforcement point's own guard. Claude therefore enumerates the paths that reach the protected resource and also goes through the audit's list of interaction patterns.